Ingrid likes lean systems. She installed the Claude desktop app on her Ubuntu laptop with `--no-install-recommends`, on a desktop that isn't KDE Plasma. Now the app forgets her login between launches.

Claude Desktop on Linux (beta) keeps the sign-in in the desktop's keyring, and her machine has none. Installing with `--no-install-recommends` means apt didn't pull in a keyring. The same happens on a minimal image that skips recommended packages. On desktops other than KDE Plasma, the answer is to install GNOME Keyring:

```bash
sudo apt install gnome-keyring
```

Then she restarts the app, signs in, quits and reopens it to see that the sign-in held. This advice doesn't apply to KDE Plasma, which comes with KDE Wallet. There, GNOME Keyring conflicts with KDE Wallet.